**What's a practical first test of whether our infrastructure could recover from an intrusion?**

Choose one critical service and find out how long it takes to rebuild from scratch. The condition is that you can't use your production identity provider or any credential an intruder could hold. Michael Moore, Anthropic's Cybersecurity Lead, gives this as the first step for designing infrastructure for resilience and flexibility in his December 2026 article "Seven security projects for defenders to start now." His reasoning is that some attacks will get through, so the goal is to limit how far an intruder can go and how long it takes you to recover.